A client or server checking on an MCP (Model Context Protocol) task with repeated `tasks/get` requests has to decide how long to wait between checks. The party running the task can suggest an interval, in milliseconds, through a field in its response:

```json
"pollFrequency": 5000
```

That example suggests five seconds. Sending `pollFrequency` is optional, and following it is recommended whenever it is present. The field is defined in SEP-1686, a 2025-10-20 proposal kept as history of the experimental tasks feature shipped in the `2025-11-25` specification.